For an outside event to arrive in a Claude Code session, Claude Code must be listening, the server must announce the event, and the two must be connected. Claude Code registers its notification listener when the MCP server declares `claude/channel` as a capability. Each event is sent as `notifications/claude/channel`, and the connection uses the stdio transport. Those three things are what a channel server needs. The feature is in research preview, with explicit enablement required on Team and Enterprise plans.